**`TypeError` when building Claude messages in Python SDK v2**

A `TypeError` raised while constructing a message after upgrading the `anthropic` Python package to 2.0.0 can come from a call like `MessageParam(role="user", content="Hello")`. That name, and the beta `BetaMessageParam`, now refer to unions, which can be neither called nor subclassed. A plain dict works, as it always did:

```python
message: MessageParam = {"role": "user", "content": "Hello"}
```

Classes that inherited from the old type should inherit from the one for their role, for example `UserMessageParam`. Annotations like `list[MessageParam]` remain valid.